The datapack-builder skill in the investment-banking plugin of Anthropic's financial-services repository names six common normalization adjustments to document in a data pack. Restructuring charges are added back if truly non-recurring. Stock-based compensation is added back per industry standard. Acquisition-related costs are added back, with amounts specified. Legal settlements or litigation costs are evaluated for recurrence risk. Asset sales or impairments are excluded from operating results. Related party adjustments are normalized to market rates.